At a small construction firm, the office coordinator, Dele, has a subcontractor agreement that needs more than one signature line. Some clauses should be initialed, the signing date should be recorded, and the project manager has to approve before the owner signs. The Jotform Sign plugin for Claude handles both the layout and the routing. It can add signature fields, dates, initials and other fillable fields, which are the spots in a document that a person completes. It can also configure recipients, signing order and approval workflows. Dele can tell Jotform Sign in conversation where the initials and date belong, list who receives the agreement, and place the project manager ahead of the owner in the order.